Shelf cards and retail flyers are Darnell's job at a housewares chain. His shoppers care first whether a product works and only second whether it's green, and his drafts keep landing as either dry specs or sermons. A middle path appeared in the Claude Cookbook's orchestrator-workers tutorial (December 19, 2024, Python), where an orchestrator LLM chooses subtasks for the input and worker LLMs carry them out.

For the eco-friendly water bottle in the sample run, the orchestrator added a benefit-practical subtask aimed at broad retail contexts. Its worker wrote problem-solution copy that began with everyday frustrations such as lukewarm coffee by mid-morning. Short paragraphs under bold headings followed, covering temperature retention, durability, convenience and cost savings, with the eco-friendly advantages woven in. Darnell gets this by submitting one task and picking that result from the outputs. If he always needs the same fixed angles, pre-defined parallelization is simpler.